Before adding anything to Claude, the office manager at a small architecture practice wants to know exactly what a form-building add-on contains and which service it talks to.

The Paperform plugin in the Claude marketplace lists its contents under "What's included". There is one Paperform connector, which connects to api.paperform.app, and there are seven skills, each covering one task:

- build-a-form
- build-a-workflow
- client-onboarding
- document-to-form
- event-registration-with-payment
- send-for-signature
- summarise-responses

The connector answers his question about the outside service. The skills show the range of jobs: creating forms from a description or a document, building Stepper workflows, onboarding clients, taking paid event registrations, sending Papersign documents for e-signature, and summarising what respondents said.